**The tag key listing as an availability probe**

Listing the organization's tag keys, with the same Admin API key and headers as the failing calls, tests whether the Claude Admin API's project tags endpoints are available to a request. A `404` on the listing means that they aren't. The causes to check:

* The beta header `ce-project-tags-2026-10-09` is missing. Project tags are in beta, so every request needs it.
* The key is for a parent organization, not the organization that holds the projects.
* The organization doesn't have access.